**Asking Claude to manage scheduled tasks in Claude Code Desktop**

Asking Claude is one of the ways to manage scheduled tasks in Claude Code Desktop, and it works in a local Desktop session. Through plain requests you can list tasks, create them, edit them, and pause them. Typing "show me my scheduled tasks" lists what you have, and "pause my dependency-audit task" puts that one task on hold.